Where do the external ID and the role ARNs come from when you create Enterprise Frontier Safeguards (beta) customer-owned storage resources in AWS by hand? They aren't yours to choose. The settings come from the CloudFormation template, all of which you copy, filling `${…}` placeholders with your values and `aws` as the partition, since **Test setup** checks parts of the result against it. In the Claude Console's **Connect storage** dialog, at **Create in AWS**, selecting **CloudFormation** downloads that template, and the ID and ARNs appear under **Your own tooling**.